If repeated rerun comments keep returning the same result on a pull request, count how many answers already exist for the current diff. Three is the threshold: after that, a rerun normally just repeats the most recent answer. Pushing a commit that alters the diff allows a new run. This limit applies to custom classifiers in Claude Approvals, the kind rerun with a comment like `@claude approvals rerun repo/change_risk`.